**`type` and `id` on an invite object**

The `type` field in a response from the Claude API's Create Invite endpoint (POST `/v1/organizations/invites`) names the kind of object, and for invites its value is always `"invite"`. The `id` field holds the ID of the invite. In Anthropic's example response the ID begins with `invite_`:

```json
{
  "id": "invite_015gWxCN9Hfg2QhZwTK7Mdeu",
  "type": "invite"
}
```

The snippet shows only these two fields; the full response includes others such as `email`, `role` and `status`.